**Self-check: true or false on controlling Claude's thinking**

**1. A prompt can only influence the thinking that happens before Claude's reply.**
False. Prompts also steer interleaved thinking, the reasoning between tool calls. One example asks Claude, after receiving tool results, to "carefully reflect on their quality and determine optimal next steps before proceeding," to plan and iterate on the new information, and then to take the best next action.

**2. A long system prompt can make Claude think more often than intended.**
True. It can happen with a large or complex system prompt. One response is to tell Claude that thinking adds latency, that it belongs only where it meaningfully improves answer quality (typically multistep reasoning), and "When in doubt, respond directly." On some models, lowering effort is the better control.

**3. That prompt is the right fix on Claude Fable 5.2.**
False. Lower the effort level instead. When Anthropic tested an instruction to answer directly without deliberating, Claude Fable 5.2 still thought at `medium` effort and above.

**4. On Claude Sonnet 5.6, start with a prompt change.**
False. Begin with `low` effort. If thinking needs to drop further, add the prompt that was tested on that model.

**5. A Go client for a Claude 5 or later model can treat the first content block as the answer.**
False. Claude 5 and later models and Claude Mythos Preview think when `Thinking` is omitted, so a response can start with `thinking` blocks. Pick blocks by `type`, and leave room for thinking in `MaxTokens`. C# uses that same name, Java and PHP use `maxTokens`, and the API parameter is `max_tokens`.